**Q: I'm sketching the data flow for a weather bot on the Claude API, with thinking and one tool. What goes in and what comes out on the very first exchange?**

Two things go in: the tools configuration, which defines your weather tool, and the user's message. When Claude decides to call the tool, three things come out: a thinking block with its reasoning, a text response, and a tool use request asking your code to run the tool.

All five pieces count toward the context window, and the three outputs are billed as output tokens. Hold on to each output, since the next request has to return every block from this turn, including the unmodified thinking block and its signature, together with the `tool_result`.